**Is there one setup procedure that covers EFS and both flavors of ZDR on Amazon Bedrock?**

There isn't. The path for Claude on Amazon Bedrock depends on what you want and for whom:

- **Zero data retention (ZDR) for your company's own use:** ask your Anthropic account team how to start.
- **ZDR for your end customers:** follow the setup procedure for end-customer ZDR.
- **Enterprise Frontier Safeguards (EFS):** follow the procedure for Enterprise Frontier Safeguards on Amazon Bedrock.

What EFS and ZDR on Bedrock share is the starting point. The account link begins from AWS, so don't use the ordinary self-serve linking steps in Anthropic's Verification Portal for them.